A platform engineer is writing her first Claude Code mod, a plugin with a hooks module. She wants it to note what Claude does to files and bundle those notes per request, without getting in Claude's way, and she is looking for a working example.

Replay Theater, in the anthropics/claude-code-playground repository, demonstrates both parts. For recording, it listens on the `tool.call` hook and always passes the call on with `next(e)`. The mod only watches, and its README says it never blocks, changes or delays an edit.

For grouping, it uses `turn.start` and `turn.complete` to collect work by turn, and it skips subagent turns. Edits that subagents make are still included, as part of the main turn's replay. She can find the mod in the folder `claude-code/mods/replay-theater`.